**Q: `$ARGUMENTS` vs `$1` in a Claude Code slash command: what's the difference?**

Both are dynamic arguments, placeholders in a command file for the values given when the command is invoked. As the plugin-dev command-development skill documents them, `$ARGUMENTS` stands for all the arguments as a single string. `$1`, `$2` and `$3` are positional arguments, each referring to one argument by its place in the order. The skill's deploy example uses the positional form, with the environment in the first position and the version in the second:

```markdown
---
description: Deploy to environment
argument-hint: [environment] [version]
---

Deploy to $1 environment using version $2
```